Crew on a ferry use a maintenance-log assistant over a satellite link that cuts out mid-answer. The developer fears that resending a question will corrupt the server's history.

The assistant streams over message threads, a beta of the Claude API (header `message-threads-2026-08-12`) where continue requests carry only new messages and a `previous_message_id`. If a continue request's stream ends before the `message_stop` event, send exactly the same request once more.

The retry may be refused with `thread_already_continued` or `thread_continue_in_flight`, because the link might have failed while the server was still generating or after it had saved the response. On either error, send your exact copy of the full conversation in a new create request, which is safe. One exception applies: after a dropped stream with a strict tool or a JSON output format, start a new thread and don't continue.